**Call IDs and results: what to persist, and when**

A call's ID and its result are the two items that an async tools client for Claude Managed Agents (beta) stores. Async tools let the agent work while tool calls are open, and the client follows those calls on an event stream that may not last. The stream can drop, and the server can end it without an error after several minutes with no event. The ID is recorded before the call starts and the result before it is sent, both in storage that outlives the client. When the stream ends, the client reconnects.